SEP-2085, a Model Context Protocol Process proposal created on 2025-12-05, specifies that upon acceptance it is implemented by adding two sections, Succession and Amendment, to the project's governance file, `docs/community/governance.mdx`. The new sections are inserted after the "Lead Maintainers (BDFL)" section and before the "Decision Process" section. SEP-2085 has Final status and is kept as a historical record of the design as accepted, so later changes are not reflected in it.